Required listener methods may differ between versions of the Zoom Windows Meeting SDK, so a method list written for one version needs checking on another. To spot methods that were added or removed, first print what the installed headers declare:

```bash
grep "= 0" SDK/x64/h/auth_service_interface.h
grep "= 0" SDK/x64/h/meeting_service_interface.h
```

Then set the results beside the lists for SDK v6.7.2.26830. That is the version covered by the document recommending this check, the Zoom plugin's Virtual Method Implementation Guide.